# Commit log: wiring a weather tool into a Go service

Four commits add a tool for Claude Opus 5.6 with the Claude Go SDK's tool runner, a beta helper that executes tools and handles the request/response cycle.

**Commit 1: import the SDK.** The client and the tool helper come from separate import paths.

```go
"github.com/anthropics/anthropic-sdk-go/v2"
"github.com/anthropics/anthropic-sdk-go/v2/toolrunner"
```

**Commit 2: declare the input.** `Location` is the only mandatory field: its `jsonschema` tag says `required`, and its description sits in a `jsonschema_description` tag. `Unit` is optional, marked `omitempty`, and lists `celsius` and `fahrenheit` as enum values next to its description.

```go
type GetWeatherInput struct {
	Location string `json:"location" jsonschema:"required" jsonschema_description:"The city and state, for example, San Francisco, CA"`
	Unit     string `json:"unit,omitempty" jsonschema:"enum=celsius,enum=fahrenheit,description=Temperature unit"`
}
```

**Commit 3: build the tool.** The constructor takes the name, the description and the handler, in that order. It returns an error as its second value, which this commit checks immediately. The handler answers with fixed text for now.

```go
getWeather, err := toolrunner.NewBetaToolFromJSONSchema(
	"get_weather",
	"Get the current weather in a given location.",
	func(ctx context.Context, input GetWeatherInput) (anthropic.BetaToolResultBlockParamContentUnion, error) {
		return anthropic.BetaToolResultBlockParamContentUnion{
			OfText: &anthropic.BetaTextBlockParam{Text: "20°C, Sunny"},
		}, nil
	},
)
if err != nil {
	log.Fatal(err)
}
```

**Commit 4: run it.** `NewToolRunner` wants a `[]anthropic.BetaTool` and then `BetaToolRunnerParams`, which holds the model, token limit and messages inside `BetaMessageNewParams`. Ranging over `runner.All(ctx)` yields a message and an error per step.

```go
client := anthropic.NewClient()
ctx := context.Background()

runner := client.Beta.Messages.NewToolRunner(
	[]anthropic.BetaTool{getWeather},
	anthropic.BetaToolRunnerParams{
		BetaMessageNewParams: anthropic.BetaMessageNewParams{
			Model:     anthropic.ModelClaudeOpus5_6,
			MaxTokens: 1024,
			Messages: []anthropic.BetaMessageParam{
				anthropic.NewBetaUserMessage(anthropic.NewBetaTextBlock("Is it sunny in Lisbon?")),
			},
		},
	},
)

for message, err := range runner.All(ctx) {
	if err != nil {
		log.Fatal(err)
	}
	fmt.Println(message)
}
```